**Event companion app in the Zoom plugin's Flutter guide: what is it?**

The event companion app is the fourth high-level scenario in the Video SDK Flutter guide of the Zoom plugin, a Claude plugin for Zoom integrations in Anthropic's knowledge-work-plugins repository. The guide describes it as a lightweight mobile client for live events.

Its distinguishing behavior is adapting the user experience (UX) to live conditions. The guide names the inputs for this in one line: "Uses live stream/session status and quality telemetry for UX adaptation." The app thus draws on two kinds of information, the status of the live stream or session and the quality telemetry, and adjusts the experience based on them.